`tabs` is the inventory field of `browser_state`, the content block that reports tab state for the Claude API's browser use tool (`browser_toolset_20260801`). It lists all tabs that are open after the call, never a delta. An empty list is allowed. A non-empty list must have exactly one entry carrying `"active": true`, as `tab-1` does here:

```json
{
  "type": "browser_state",
  "tabs": [
    {
      "tab_id": "tab-1",
      "title": "Documentation",
      "url": "https://example.com/docs",
      "active": true
    },
    { "tab_id": "tab-2", "title": "Pricing", "url": "https://example.com/pricing" }
  ]
}
```